**`traces.endpoint_url` came back null on my `anthropic_telemetry_destination`. That means traces have nowhere to go, doesn't it?**

No, a `null` there only means the destination has no traces-specific URL. The Anthropic Terraform provider's `anthropic_telemetry_destination` data source has two fields named `endpoint_url`. The top-level one is the base URL of the destination's OTLP/HTTP endpoint. The nested `traces.endpoint_url` is the full URL that the API posts traces to, returned exactly as registered, or `null` if the destination doesn't have one.

When `traces.endpoint_url` is `null`, the API posts traces to the top-level `endpoint_url` with `/v1/traces` appended. When it is set, the API uses that full URL and does not append the per-signal path.